One charge can show up under no product in a morning pull from the Claude Enterprise Analytics API and under a named product in a later pull. A store that merges both pulls keeps the two versions and counts the charge twice, so overwrite the saved rows whenever recent days are requested again. The earlier version is a `product: null` row, which a cost or usage report grouped by `product` uses for anything not attributed to a known product, including some of the newest activity.